**Q: Which key and permission do I need to close out a review case?**

An Admin API key that has the `write:compliance_review_cases` scope can do it. That key can call the Claude API's beta Respond to Review Case endpoint, `POST /v1/compliance/review/cases/{case_id}/respond`, which submits your organization's conclusion on a compliance review case, meaning a record of messages that Anthropic flagged for your review. Keep in mind what that scope allows: a response sent through this endpoint closes the case, and a closed case can't be reopened.